About 367K tokens is where compaction runs by default in a Claude Code session on the Fable models, Sonnet 5 and later, Haiku 5.5, or Opus 4.7 and later, although some cases push it later. These current native 1M models get a 400K window that Anthropic picked while tuning per model for cost and performance. The per-model tuned window is called `auto`; sessions use it unless you set a size, and it is the recommended choice.